A typo in a token endpoint or client ID, discovered after a credential has been saved to a Claude Managed Agents vault (beta), cannot be corrected with an update. The fix is to archive that credential and create a replacement with the right value. The same holds for a wrong MCP server URL or secret name. These values are locked at creation because they are the credential's structural fields: `token_endpoint`, `client_id`, `mcp_server_url` and `secret_name`.